A freelance consultant pays Anthropic directly for Claude Max and has just hired her first employees. She wants to move to the Team plan now, but two weeks remain in her paid period, and she is considering waiting so that she doesn't pay twice.

Waiting isn't needed. When someone upgrades in place from Pro, Max, or Ultra to Team, and bought the subscription directly from Anthropic, the individual subscription is cancelled automatically. The unused portion of the billing period comes back as a prorated refund.

The refund is issued about 24 hours after the Team payment goes through. Depending on the bank, it can take several more business days to appear on the statement, so she may see the Team charge first. Subscriptions bought through Google Play or the Apple App Store are handled differently.